Between the query and the results, nothing arrives for a while: the search is running. Before that pause, a client streaming from the Claude Messages API may have seen `message_start`, text in which Claude decides to search, and a `server_tool_use` block named `web_search` with its query streamed in. Afterward comes a `web_search_tool_result` block, and then the answer with citations. This sequence is one way a turn with the web search tool unfolds when streaming is enabled.